**Does deleting a chat also wipe the designs and slide decks I made in it?**

Usually yes, in Claude Desktop on third-party (3P), whether you or the app deletes the chat, provided `artifactsEnabled` is `true` at that time. Exceptions apply: items still in use survive automatic deletion (20.10192.0 or later), and items that several chats changed can stay (20.3155.0 or later).

A copy that you made with **Duplicate** isn't deleted with the chat and stays until you delete it.

Version 20.24353.0 or later keeps designs and decks in other cases too, some past the retention period. For example, when you delete a chat, the app keeps a deck that you had worked on before the chat began, and a design that a remaining deck shows.